**Your choice of worker determines the built-in tools**

Which built-in tools run in a self-hosted Claude Managed Agents (beta) sandbox depends on the program that serves the environment's work queue. Running the `ant` CLI gives its fixed set. An SDK worker offers either the `EnvironmentWorker` default or `beta_agent_toolset(env)`. None of this arises when Anthropic runs the container, because a `cloud` environment delivers the built-in tools via `agent_toolset_20260401`.